# Troubleshooting: a Claude plugin's skill runs but can't reach its service

**Symptom.** You added a Claude plugin and its skill loads, yet Claude can't get to the outside service that the skill depends on.

**Cause.** Skills load regardless of whether you've connected anything. Access to the service comes from the plugin's bundled connector, and a skill that relies on that service can't reach it until the connector shows **Connected**.

**Check the connector's state.** Go to `claude.ai/customize/plugins/yours`, open the plugin, and look under **Connectors**.

| State | Meaning | Action |
| :- | :- | :- |
| **Connected** | The connector is already connected on your account | Nothing more to do |
| **Not connected** or **Not added** | You haven't connected it, or it isn't on your account yet | Add or connect it from the plugin's page |

**Fix by plan.**

* On Free, Pro, Max, and Ultra plans, Claude may connect the connector at the moment you add the plugin, or it may ask you to sign in to it. If the state still isn't **Connected**, add or connect it from the plugin's page.
* On Team and Enterprise plans, an Owner adds a plugin's connectors for the organization. When you can't add the connector yourself, ask an Owner to add it, and then connect it with your own account.

**Check the provider's requirements.** The service behind a connector is run by its provider, and that provider may require its own account or a paid plan.

Once the state reads **Connected**, run the skill or command again. Connect the connector first whenever a skill or command uses it.